**Decision guide: update, switch, or delete a Claude Tag domain entry**

A domain entry in a Claude Tag Bundle either allows or blocks Claude's requests to the hosts that it lists. With the beta Claude Tag API, open to Claude Enterprise organizations only, you can alter an existing entry in a few ways.

**First, can the API make the change?** Certain organizations are unable to add or update entries, including ones whose data is stored outside the US. Changes also need an Enterprise Admin API key with `write:claude_tag`. That scope is powerful: it allows hosts and removes any block entry that isn't read-only, including entries that someone else added, so few people should have it.

**You want different requests to match.** Update the entry. Its ID persists, and unsent fields stay as they are.

**You want an allow to become a block, or the opposite.** An update can do this, but the request needs more fields than a match change.

**You want the rule gone.** Delete it, as in this Python call:

```python
deleted = client.beta.organization.claude_tag.bundles.domains.delete(
    "apr_01Tk7mWb4XcQ9dF2yLs8Vn3e",
    bundle_id="capp_011CZkZjLP1cWxj5EtMmdgbq",
)
```

A response with `"type": "bundle_domain_deleted"` confirms it, and `deleted.bundle_domain_id` holds the entry's ID.

**You want to cut off a host that an allow entry names.** Deleting the allow entry isn't a reliable way to do it. The surviving entries, any credentials, and the environment (Claude's sandbox) then decide, and the environment might allow even more than the entry did. A block entry is the tool for refusing requests to a host that Claude could otherwise reach, though it doesn't cover every route, such as Claude's fetch tool.